A slash command shipped inside a Claude Code plugin often needs to run one of the plugin's scripts, load its configuration, reach its templates, or point at its other files in a portable way. All of these depend on knowing the plugin's absolute path. Plugin commands get that path from an environment variable, `${CLAUDE_PLUGIN_ROOT}`, which the plugin-dev plugin's command-development skill describes among its plugin-specific features.